**As far as I know, deferral only applies to tools I define myself, and anything from a server on the MCP connector always loads in full. Right?**

No. The toolset of a server attached through the MCP connector can be deferred too. On August 19, 2026, Anthropic attached a public GitHub MCP server to a 20-issue triage agent on Claude Sonnet 5. Three runs with the toolset deferred averaged $0.56 USD against $0.70 USD loaded, a 20% drop, and both arms answered 17, 16 and 16 issues correctly. The behavior differed, though. These requests carried no tool search tool, and the deferred runs never called any of the server's tools, while each loaded run called `issue_read` 3 or 4 times.